**`BetaTelemetryDestinationTestFailure`**

`BetaTelemetryDestinationTestFailure` is the `result` object that the Claude API's beta Test a Telemetry Destination endpoint returns when the test span was not delivered to the destination. Its type is `failure`, and `error` holds the reason. The endpoint, `POST /v1/organizations/telemetry_destinations/{destination_id}/test`, still responds with HTTP 200 in this case, so the failure has to be read from the response body.